The content rewrite guide of the seo-ai-visibility skill, in Anthropic's small-business plugin, sets four rules for a web page title. It should be under about 60 characters, be unique, say what the page is, and lead with the thing being searched for. The guide illustrates this with an example HVAC business, replacing a title that opens with "Home" and ends in a slogan:

```
Bad:   Home | Okonkwo Mechanical | Your Trusted HVAC Partner Since 2009
Good:  Commercial HVAC Service in Bergen County NJ | Okonkwo Mechanical
```